A draft rebalance should not leave a client short on a distribution, so no sell from an IRA enters the plan until required minimum distribution (RMD) status has been checked. If a sale has to happen and an RMD is already required, that RMD is the preferred funding source, ahead of an unrelated one. The rule is among the Rebalance Prep instructions in portfolio-rebalance-review, a skill that Anthropic includes in its Claude for Financial Advisors plugin.